**The surgical-edit instruction for Claude Fable 5.1**

The surgical-edit instruction stops Claude Fable 5.1 from rewriting entire files for small changes. Append it to the system prompt or to the first user message:

```text
The number of tokens used to edit files is best minimized, all else being equal. Therefore, when it will not affect the end result, try to surgically edit a file rather than rewrite the entire thing.
```

Once the text is in place, Claude Fable 5.1 handles small and medium changes the way Claude Fable 5 does.